**The Hybrid Pattern in the Zoom plugin**

"Hybrid Pattern" is the name that the `zoom-mcp` skill gives to a way of combining Zoom MCP with the Zoom REST API. The skill is part of the partner-built Zoom plugin in Anthropic's `knowledge-work-plugins` repository. Under the pattern, Claude uses MCP first when the user starts with meeting content or recap intent. It hands off to REST only if the next action becomes a deterministic resource-management step, such as rescheduling or deleting the meeting. If no such step arises, the condition for the handoff is not met.